Mateo maintains two agents for a logistics company, one in TypeScript and one in Python. He wants the smallest piece of code that saves each agent's conversations to a key-value store and reads them back later.

In the Claude Agent SDK, that is a `SessionStore` with only its two required methods. `append` receives a `SessionKey`, which addresses one transcript, plus a batch of transcript entries to write. `load` takes a key and returns the stored entries, or `null` (`None` in Python) when the session is unknown. Both methods are asynchronous. The TypeScript signatures are:

```typescript
append(key: SessionKey, entries: SessionStoreEntry[]): Promise<void>;
load(key: SessionKey): Promise<SessionStoreEntry[] | null>;
```

The Python equivalents are:

```python
async def append(
    self, key: SessionKey, entries: list[SessionStoreEntry]
) -> None: ...
async def load(self, key: SessionKey) -> list[SessionStoreEntry] | None: ...
```

The four other methods on the interface are optional.